A Claude Console organization managed through a cloud provider does not qualify for setting Cloud KMS keys and Cloud Storage buckets for Enterprise Frontier Safeguards (EFS, beta) on Google Cloud's Agent Platform. The organization must be one that isn't managed that way. The customer also proves ownership of every project involved, meaning any that sends requests or holds a key or bucket, and obtains Anthropic's approval. Together these are the three requirements of the beta data controls API on the Claude API, and the account team's setup guide explains how to satisfy them.